Chat, message, file, and session endpoints in Anthropic's Compliance API are limited to Claude Enterprise content. Claude Console workloads, and Claude API workloads authenticated with an API key, show up differently. Their administrative and resource events are exposed through the Activity Feed, the Compliance API's event log, while their prompt text and model responses are not exposed. One exception exists, which is a flagged message returned by the Safety Cases API.